**A two-line summary isn't the case**

Hana runs a university consulting club. Before a session, she describes a case to Claude from memory in two sentences and asks for practice materials. Her summary contains none of the case's revenue or cost figures.

Tailored case practice with Claude has one piece of required context: the case material itself, such as a practice case problem in PDF form. Uploading the file lets Claude analyze the case, find the relevant data points, and build the tools needed to practice effectively.

Hana's fix is to upload the case PDF instead of paraphrasing it, then state her goal and request. With the document in the conversation, Claude can work from the case's own data when it builds a spreadsheet model and guidance on what her club members should analyze.